Cowork, Claude Code and Claude for Microsoft 365 are the products with stable coverage in the Compliance API session endpoints, and for Cowork that holds for both local sessions (on users' machines) and remote sessions (in the cloud). Beta coverage applies to Claude Science, the Claude add-ins for Google Docs, Google Sheets and Google Slides, Claude in Chrome, Claude Tag and the new projects experience. The endpoints are offered only to Claude Enterprise organizations.